**Q: I'm staring at an empty eval file for our commerce agent. Who should help write the cases, where do they come from, and how many is enough to begin?**

Anthropic's "A guide to the anatomy of effective commerce agents" (September 2, 2026) calls 50-100 eval cases per user flow a good starting point. It recommends designing them with subject-matter experts who see failures firsthand, such as people in Product, Legal, Merchant Ops, Customer Care, and Category Management. Real failures make the best evals, the guide says, and production transcripts are a great stream of new cases, especially tricky ones. It adds that coding agents are good at generating additional cases and adversarial variants.